**Webhooks and integrations via the Ninout connector for Claude: supported?**

Both are. The Ninout connector lets you configure four things for your forms through conversation with Claude: AI-assisted input support, external data lookups, webhook notifications, and external service integrations. These sit alongside the connector's other abilities, which cover designing, publishing, and analyzing forms without an admin screen. Its tool list includes related names such as `create_ai_lookup`, `create_lookup`, and `create_service_integration`. Ninout is the platform behind Ask One, CREATIVE SURVEY, and Fan Fan Fan, and using the connector requires an account for one of those services together with a contract for the Ninout MCP option.